On her second day at a logistics startup, a junior engineer named Aisha has the database connector installed in her coding agent, but every attempt to reach the company's Couchbase cluster fails. She suspects her settings and does not know where to begin.

The connector is the Couchbase MCP server, the part of the Couchbase plugin for Claude that links it to a live cluster. The plugin includes a skill for her problem, `couchbase-mcp-setup`. Its stated purpose is to "Guide a user through configuring the Couchbase MCP server in their coding agent."

The skill's description in the Claude marketplace names her case directly: it is to be used when the Couchbase MCP server is installed but its connection fails. The description also points to the `CB_*` environment variables, the settings whose names begin with `CB_`. Aisha can describe the failed connection and follow the skill's guidance through the configuration.